While adding `brk-multihub://pivot.claude.ai` to an Entra app for Claude for Microsoft 365, an admin may find a second Claude redirect URI already registered. Microsoft sign-in, which connects the add-in with the Office work account, works without it. The only reason to keep it is that Bedrock's sign-in or a manifest's sign-in relies on the same app in Office on the web. Otherwise, the entry to delete is `https://pivot.claude.ai/msal-redirect.html`.